For an investor who wants to follow a research calendar and join upcoming forums from Claude, five tools in one marketplace plugin deal with schedules and events. Schedules are covered by `bwg_forward_schedule` and `bwg_forward_schedule_changes`, while event registration is covered by `bwg_register_event`, `bwg_my_registered_events` and `bwg_cancel_event_registration`. These five come with BWG Global Research, the Claude Marketplace plugin whose schedule and forum access depends on subscription entitlements.